After exporting `CLAUDE_CODE_EFFORT_LEVEL=auto` so that Claude Code sends no effort level, you can verify the result by reading one line of output. A bare `Effort level: auto` confirms nothing is sent, while a parenthetical, as in `Effort level: auto (currently <level>)`, shows that a level still is. That line comes from `/effort status`. On versions earlier than v2.1.304 the check was unreliable, as it showed `Effort level: auto (currently high)` even with no level sent.